**An invite went to the wrong address: is a seat tied up?**

That depends on the Claude Enterprise plan. Where seats come from a finite pool, the mistaken invitation holds one for as long as it remains unaccepted, the state that the Admin API calls `pending`. You recover the seat by withdrawing the invite, or by waiting until it expires. If the plan has no seat pool, the stray invitation uses up no capacity at all.